Synthesis and original analysis are where a researcher's effort belongs in a literature review, yet the process typically means going through hundreds of papers to find about a dozen important ones. To shorten that sorting stage, the researcher can give specific research questions to Claude. Relevance is then judged against those questions instead of the broad topic alone, connected databases such as PubMed are searched in a systematic way, and the resulting findings come back organized by Claude.